An architect named Lucía is content to let Claude search her mail freely, but she wants to be asked before anything lands on a client's calendar, and she wants no automatic mail filters created at all. Titan MCP, the integration behind the Titan Email plugin that connects Claude to a Titan business email account, supports this split because permissions are set tool by tool. In Claude's connector settings, each tool can be set to one of three levels: Always allow, Needs approval, or Blocked. Lucía can put `searchMsgs` on Always allow, `insertEvent` on Needs approval, and `createRule` on Blocked. Her middle choice matches the warning in the plugin's Claude marketplace listing that creating events notifies other people and should be reviewed before approval.